**Q: I'm new to admin work on Claude Platform. What kind of key do I make for the Safety Cases API, and which permissions do I tick?**

With the Compliance API turned on, an organization admin creates a Console Admin API key. You won't tick anything, because there are no scopes to select. While the Safety Cases API (in beta, used to list, read, and respond to Safety Cases from Anthropic) is available to your organization, each Console Admin API key you create receives access to it.

That makes these keys powerful. Besides reaching Safety Cases, such a key can do all the other things a Console Admin API key does, managing workspaces for example. Restrict who is allowed to create and hold them, and delete the ones you have no need for.